**I'm assuming we'll need to build a data pipeline or buy a separate tool to see Claude Code contribution metrics. True?**

No, neither is needed. Contribution metrics, which track pull requests merged and code committed with and without Claude Code assistance, appear in your existing Claude Code analytics dashboard, and Anthropic says no external tools or data pipelines are required. That dashboard is accessible to workspace admins and owners. The setup consists of installing the Claude GitHub App, turning on GitHub Analytics in the admin settings and authenticating to your organization's GitHub account, after which the metrics populate on the dashboard automatically. Anthropic launched the feature in public beta on January 29, 2026.